**What arguments does a hook callback take in the Python Claude Agent SDK, and where do the type hints come from?**

A hook is a function that the SDK calls on a lifecycle event. In Python it is async, takes three parameters and returns a `HookJSONOutput`. The types `HookContext`, `HookInput` and `HookJSONOutput` are imported from `claude_agent_sdk.types`.

```python
from claude_agent_sdk.types import HookContext, HookInput, HookJSONOutput

async def my_hook(
    input_data: HookInput, tool_use_id: str | None, context: HookContext
) -> HookJSONOutput:
    return {
        "hookSpecificOutput": {
            "hookEventName": "UserPromptSubmit",
            "additionalContext": "Injected into the model's context",
        }
    }
```

The order is `input_data`, `tool_use_id`, `context`. Since `tool_use_id` is typed `str | None`, code that reads it should be ready for a `None` value.